A platform engineer at a publishing house has one token script that should serve several internal MCP servers. He has been copying it under different names, each copy hard-coded for one server.

In Claude Desktop on 3P, the `headersHelperArgs` key on a `managedMcpServers` entry removes the need for copies. It is a list of arguments handed to the headers helper, the executable named in `headersHelper` that prints request headers as JSON. Each item holds one argument, and the items are passed in order. The key has no default.

```json
"headersHelper": "/opt/corp/bin/corp-sso-token",
"headersHelperArgs": ["--service", "ticketing"]
```

The two arguments here are his own script's options. Secrets must stay out of the list, because arguments appear in the app log and other processes on the device can see them. An app version that doesn't read `headersHelperArgs` runs the helper with no arguments at all.